**Q: With Botify MCP, do page changes get deployed from Claude itself? That's how I understood it.**

A: Not according to the plugin's description, which places deployment in Botify. The Claude marketplace listing for Botify MCP, which brings Botify's GEO and SEO data into Claude, divides the work this way: you draft page optimizations in Claude, and you deploy them from Botify. It adds a third kind of action, which is automating recurring work with AI workflows. The listing presents these steps as what follows the insights: "Then act on it: draft page optimizations in Claude, deploy them from Botify, and automate recurring work with AI workflows."